Marisol runs events for a trade association and came back from two weeks away to hundreds of unread Slack messages about the spring conference. Her admin has switched on Claude Tag, which puts Claude in the team's Slack, but hasn't connected any outside tools. She assumes she has to wait.

She can start now. Claude Tag delivers work before a single connector (Claude's own credential for an outside tool) has been added. Working from Slack content alone, Claude can catch a team up on a channel or thread, triage a request channel, turn a discussion into a doc, and track a project from channel history. Marisol can ask Claude to catch her up on the conference channel, then have it turn the long venue thread into a doc. Connectors come in later, when she wants Claude to act in tools beyond Slack.